**Q: What was the timeline once Money Forward decided to go beyond its Claude Code trial, and what happened to the trial's discussion channel?**

Money Forward, the Japanese cloud-based financial software company, rolled out Claude Code organization-wide in July. In August it hosted a training workshop with Anthropic. Anthropic's case study says that after those two steps Claude Code became essential infrastructure at the company. The public channel that had been created for the original trial, where participants exchanged thoughts and shared how they used the tool, stayed in use. It became the official Claude Code channel and the most active AI-related channel at Money Forward.